Getting clean content out of a URL, even when the page is rendered by JavaScript, is one capability available to Claude Code users through a marketplace plugin. Searching the web and receiving results optimized for large language models ("LLM-optimized results") is another. Both capabilities are claimed in the Claude marketplace listing for Tavily, a plugin that gives Claude Code skills for working with real-time web data.